Moderating the same 1 billion monthly posts can cost an estimated $3,610 or $180,500 USD, depending on the Claude model. The low figure belongs to Claude Haiku 5.5. The high figure results from rates of $5.00 per million input tokens and $25.00 per million output tokens, applied to 28,600 million input tokens ($143,000) and 1,500 million output tokens ($37,500). In Anthropic's projection, which real spending may not match, those rates apply to both Claude Opus 5 and Claude Opus 4.8.